ShipHero MCP is a Claude marketplace plugin that reaches a user's ShipHero account by connecting to the ShipHero Public API. It has a stated prerequisite: the user must have a ShipHero account, and API access must be enabled on it. An account without API access enabled does not meet the plugin's requirement.